**Planning worksheet: assigning MCP tunnel work before a Claude Enterprise rollout**

A team lead preparing to deploy an MCP tunnel, which protects traffic between Anthropic and a proxy in the organization's network, needs a name beside every task that falls to the organization. Begin by crossing out the three tasks that belong to Anthropic:

- It restricts tunnel access so that Anthropic is the only sender of requests.
- It validates the proxy's server certificate against the organization's certificate authority (CA) before sending requests to that proxy.
- It sends Claude's requests solely to tunnels that the organization owns.

The organization carries responsibility for all content and traffic that crosses its tunnel, and for each row below. The suggested assignees are only examples.

| Task | Example assignee |
| --- | --- |
| Guard the connect token, the setup token and the TLS private keys with the organization's secrets-management controls | Secrets administrator |
| Track expiry dates and replace the connect token, the server certificate and the CA in time | Tunnel operator |
| Require OAuth on every MCP server | Each server's maintainer |
| Give each MCP server only the tools that its purpose calls for | Each server's maintainer |
| Restrict network access to the proxy and to the MCP servers | Network team |
| Notify the Anthropic account team of a suspected compromise | Incident lead |

The OAuth and network rows stay necessary despite Anthropic's access restriction. The proxy doesn't authenticate its caller, so any process able to reach it can reach the MCP servers, and a system between Anthropic and the proxy can inject its own requests.